The `supplier-escape-to-alternate-source` skill calls itself the "cross-area proof point" of Anthropic's Claude for Manufacturing plugin. By the skill's account, a quality finding essentially never starts a sourcing action automatically today, because quality and purchasing live in different systems and different departments. It presents that handoff from quality to purchasing as the whole point of the chain it runs.